**Q: Where did the Queue button go in Cowork? I want to line up a follow-up while Claude is still responding.**

Use Send. Claude Desktop v1.21459.0 (2026-07-14) changed the Cowork composer, the message box, so that it keeps the standard Send button while a response is running rather than showing a separate Queue button. The Send button appears when you type, and sending in the middle of a response queues your message. Queuing itself wasn't removed; only the dedicated button was. Type the follow-up while Claude is working, press Send, and the message goes into the queue.